**Omitting `url_policy` from the browser toolset**

`url_policy` (`urlPolicy` in TypeScript) is the option that supplies a function for approving `navigate` URLs in the beta SDK browser toolset. When you leave it out, the SDK checks no URL at all. The Claude API adds no backstop, because it doesn't filter the URLs Claude opens. Here `MyBrowser` is your subclass of `BetaAbstractBrowserToolset20260801` and `backend` is the object that controls your browser:

```python
browser = MyBrowser(backend)  # no URL policy: the SDK checks no URL
```